**Q: Do I have to list models by hand when connecting Claude Desktop on 3P to Claude Models on Google Cloud (Anthropic managed), and are the names special Google ones?**

It depends on the credential. With **Interactive sign-in** (in-app Google sign-in) or **Cloud vendor profile** (gcloud sign-in or a credentials file), you must add at least one full model ID under **Models**. In a hand-written configuration, that list goes in the `inferenceModels` key. The helper script method is the exception: it doesn't need the list.

As for names, they aren't Google-specific. This provider uses the same model IDs as the Claude API, such as `claude-sonnet-5-5`.